Anthropic's code modernization plugin packages the steps for modernizing legacy systems that the guide "The AI investment firm" describes. Those steps begin with Claude mapping a legacy system and extracting its business rules, then move to an upgrade, port, or rebuild checked by running old and new versions side by side. The guide notes that more ready-made plugins are in the plugin directory and in the financial services and knowledge work marketplaces.